A personal finance Q&A site wrote its own classifier to guess which questions deserve reasoning from Claude Sonnet 5.5. "What is an index fund?" should be quick, and a comparison of two mortgage payoff plans should not. Adaptive thinking covers this: it is the thinking mode in which Claude determines when to think and how much. On Claude Sonnet 5.5 it is the default. The developer keeps two ways to steer it, effort and prompting. Effort is set with `output_config.effort` in the Messages API and is the recommended control for thinking depth wherever adaptive thinking is available. At higher levels Claude Sonnet 5.5 thinks more readily and at greater length, and at lower levels it can skip thinking on simpler problems. The word `adaptive` is never a valid effort value, since it names the mode.